**Decision guide: does the Anthropic Python SDK have a method for this organization task?**

Several beta resources under `client.beta.organization` offer fewer than the full set of create, retrieve, update, list and delete methods. Match the task to the resource before writing code.

**You want to inspect RBAC (role-based access control) roles.** Use `rbac_roles.list(**params)` for a `SyncPageCursor[BetaRBACRole]` from GET /v1/organizations/rbac_roles, or `rbac_roles.retrieve(rbac_role_id)` for one `BetaRBACRole` from GET /v1/organizations/rbac_roles/{rbac_role_id}. Creating, editing or deleting a role has no listed method.

**You want to add or browse plugin versions.** `plugins.versions.create(plugin_id, **params)` posts to /v1/organizations/plugins/{plugin_id}/versions and yields a `BetaPluginVersion`. `plugins.versions.list(plugin_id, **params)` reads the same path with GET and yields `SyncPageCursor[BetaPluginVersion]`. Updating or deleting a version has no listed method.

**You want to work with plugin shares.** Listing is the only operation. `plugins.shares.list(plugin_id, **params)` issues GET /v1/organizations/plugins/{plugin_id}/shares, and the result is `SyncPageCursor[BetaPluginShare]`.

**You want to work with a plugin marketplace.** At /v1/organizations/plugin_marketplaces/{marketplace_id}, `plugin_marketplaces.retrieve(marketplace_id, **params)` reads with GET and `plugin_marketplaces.update(marketplace_id, **params)` changes with POST, both producing `BetaPluginMarketplace`. `plugin_marketplaces.list(**params)` issues GET /v1/organizations/plugin_marketplaces and produces `SyncPageCursor[BetaPluginMarketplace]`. Neither a create nor a delete method is listed for marketplaces.

**You want the organization's Academy enrollments.** Call `academy.enrollments.list(**params)`, which issues GET /v1/organizations/academy/enrollments and produces `SyncPageCursor[BetaAcademyEnrollment]`.